**I trimmed `settingSources` in my TypeScript Claude Agent SDK app, and now a CLAUDE.md file that used to load no longer seems to. Is there a connection?**

There can be, because that list does two jobs. In the Claude Agent SDK, `settingSources` (TypeScript) and `setting_sources` (Python) determine which settings files load, and the very same list determines which CLAUDE.md files load. The three sources are user, project and local. When you narrow the list to keep some settings out, you're also changing the CLAUDE.md selection, so compare the sources you removed with the ones you still list whenever a CLAUDE.md file goes missing.